`output-300k-2026-03-24` is a beta header that raises the batch `max_tokens` cap to 300,000. It has that effect on Claude Opus 5.5, Claude Opus 5, Claude Opus 4.8, Claude Opus 4.7, Claude Opus 4.6, Claude Sonnet 5.5, and Claude Sonnet 5. It does not raise the cap on Claude Opus 5.6, so a workload on one of those models that needs more than 128,000 output tokens in a single turn should stay there.